A newer activity, an attestation that shows in the response, or two consecutive runs that fit another decision-table row: each of these resolves one family of placeholders in the Compliance API's daily Security posture check. Until one occurs, you flag nothing more for the control. A placeholder is a stand-in for what the stored activities or the endpoint's results lack, and the family with these rules is the one keyed on the control alone, from rows 9, 11, and 15.